The `mail:` block in the settings file of a self-hosted Claude Managed Agents server defines how risk detection alerts are emailed. It names the SMTP server in `host`, the sender in `from`, the list of addresses in `recipients`, and the sign-in name in `username`. A `console:` block accompanies it, and its `url` is the address that the emails link to.

```yaml
mail:
  host: smtp.example.com
  from: cma-server@example.com
  recipients:
    - alerts@example.com
  username: mailer
console:
  url: https://cma.example.com
```